Product counsel at a fitness app company drafts terms of service in the word processor that everyone there uses for documents and spreadsheets. She wants to find out whether that bundle of programs is the one her legal plugin comes set up for.

The relevant category in the Legal Productivity Plugin, from Anthropic's knowledge-work-plugins repository, is `~~office suite`. Plugin files use that placeholder for whichever office suite the user connects. The included MCP server is Microsoft 365, and Google Workspace is listed as another option. So a company on Microsoft 365 matches the included server for this category, and a company on Google Workspace connects an MCP server for it. The workflows are written around the category rather than a named product, which is why any MCP server in the office suite category works.